**Q: I've got the copilot-kit-ag-ui quickstart running and edited the agent's prompt. Once I run `ant apply`, the running server picks up the change, doesn't it?**

A: Not until you restart it. After an edit to `agents/financial-assistant.md`, a bare `ant apply --yes` publishes the new agent version, and the server must be restarted to pin it.

For reference, first-time setup of this anthropics/claude-quickstarts demo is:

```sh
npm install
ant apply --yes agents environments
npm run dev
```

The `ant apply` step runs once and needs version 2.0 or later of the `ant` CLI. The `--yes` flag is for when there is no terminal for the confirmation prompt. `npm run dev` starts the server on :8787 and the web app on :5173.